A bookshop owner sometimes answers reviews from her phone on quiet afternoons and loses track of which ones she has handled. When she asks for help clearing the backlog, she does not want a second reply written to a customer she thanked last week.

Anthropic's Small Business plugin covers this in its review-reputation skill. The response-patterns reference gives two linked instructions: "Do not respond to a review the owner has already answered. Check for an existing owner response before drafting anything."

The check comes first, ahead of any writing. For each review in the bookshop's backlog, Claude is to look for a response the owner has already posted. If one exists, that review gets no new reply. The reviews still unanswered move on to drafting, and each draft then waits for the owner's approval before it is posted.